`SSH authentication failed` and `HTTPS authentication failed` follow the line `Failed to clone marketplace repository:` when Claude Code cannot clone a git-hosted plugin marketplace during an add or update. Despite the wording, inspect the repository before your credentials. A misspelled `owner/repo`, a repository that doesn't exist, and a private repository you can't see all end in these messages. Confirm existence and access by opening the repository URL in a browser or by running this in a terminal:

```shell
git ls-remote <url>
```

Credentials are the cause once the repository checks out.